`cache_control` is governed by two separate rules inside a message thread, a beta feature (header `message-threads-2026-08-12`) that lets the Claude Messages API hold a conversation briefly so that later requests send only new messages. Attached to `system` or `tools`, it travels with those fields and appears only in the create request that starts the thread. At the top level of the request, it is a fixed field: every request of the thread must carry the same value. A request that changes the top-level value gets a 400 with `thread_fingerprint_mismatch`.